**Choosing between REST and MCP for Zoom meetings**

Which route suits a Zoom meeting project depends on its primary goal. If an AI agent will be invoking tools, for instance to manage meetings through natural-language requests, the Zoom plugin's Meeting Automation guide sends the work to `zoom-mcp`, which it treats as an optional alternative. If the aim is deterministic automation running on a backend, the same guide keeps the work on the Zoom REST API, handled by its primary skill, `zoom-rest-api`. The Zoom plugin is a partner-built plugin for Claude.